**The diagnosis says kind `multiple`, yet my messages are byte-identical. Where should I be looking?**

Check your startup, resume and reconnect code. On the Claude API, the preserved-thinking break `system_and_tools_changed` has kind `multiple` and means that the system prompt and the tools were both re-derived while the messages stayed untouched. Replayed `thinking` blocks are verified against everything before them, so identical messages are not enough.

A classic trigger is a connector that lands on request 2; a restart or resume that rebuilds both pieces does the same. In `prefix_diff.py` output you will see a `system` change line and a `tools` change line together.

The fix is to store the prompt and tool text with the conversation and replay that stored text across restarts and across model switches.